**Which keys does a handmade tool result need in PHP, and where do I find the ID of Claude's tool call?**

The ID is on the tool call block. While iterating the beta tool runner in Anthropic's PHP SDK, look through `$message->content` for instances of `\Anthropic\Beta\Messages\BetaToolUseBlock`. Each has an `id` and an `input`. Build one array per block with `type`, `tool_use_id` and `content`, and add `cache_control` to enable prompt caching:

```php
foreach ($runner as $message) {
    $toolResults = [];
    foreach ($message->content as $block) {
        if ($block instanceof \Anthropic\Beta\Messages\BetaToolUseBlock) {
            $toolResults[] = [
                'type' => 'tool_result',
                'tool_use_id' => $block->id,
                'content' => $searchDocuments->run($block->input),
                'cache_control' => ['type' => 'ephemeral'],
            ];
        }
    }
    // If $toolResults is not empty, push it with pushMessages().
}
```

`$runner` comes from `$client->beta->messages->toolRunner(...)`, and `$searchDocuments` is the tool passed to it. When the array is non-empty, hand it to `$runner->pushMessages()` together with the assistant message.